**`workspace_ids[]` and destination state**

The `workspace_ids[]` query parameter of List Telemetry Destinations, the beta Claude API endpoint at `GET /v1/organizations/telemetry_destinations`, filters by workspace coverage and takes no account of a destination's state. Destinations in either state can match. Each destination reports its state in a `state` field, for example `{"type": "enabled"}`, but that value plays no part in whether the destination is returned for the workspaces requested.